**Q: If a global "off" setting overrides a specific "on" setting but the docs say it does, that isn't reported as a finding, right?**

Right. The Claude Security plugin's Configuration Interaction Audit calls this pattern master-switch shadowing: a broad "off" option silently neuters a narrow "on" option that the operator believes is active. When the master switch is documented to have that reach, the combination counts as known, and known combinations are recorded as covered instead of reported. When that reach is undocumented, Claude reports it under class 2, inconsistent combinations, the class for option assignments a program accepts without error, warning or documented description although the code requires them excluded.